An interpreter older than Python 3.10 does not meet the requirement of the Anthropic Python SDK, so the version is worth checking first. On 3.10 or anything later, the command below installs the SDK. A team whose code targets a 0.x release has an extra task, because upgrading brings breaking changes. The list of those changes is the v1 migration guide at github.com/anthropics/anthropic-sdk-python/blob/main/MIGRATION.md.

```bash
pip install anthropic
```